**Claude finds my recent Outlook mail fine but misses old messages that I know were archived. I thought archives were included?**

One kind is. Email search in the Microsoft 365 connector covers your primary mailbox, including the Archive folder inside it, plus any shared mailboxes you can access. It leaves out the Online Archive mailbox, also called the In-Place Archive, which is a separate mailbox. If a retention policy has moved those older messages there, they won't show up in results. Look at where the missing mail sits: messages in the primary mailbox's Archive folder are searchable, and those in the Online Archive aren't.